Danil, a bootcamp student, watches a classmate give one instruction about a failing test. The software then runs the test, reads the result, changes a file, and runs the test again. Danil expected one question to produce one answer, and he wants to know what kind of program keeps going like that.

His classmate is using Claude Code, which works as an AI agent. An AI agent is software that can interact with its environment and perform actions to complete a defined goal. At its core, it works by having a large language model operate in a loop in real time. In what Danil saw, the defined goal was a passing test and the environment was the project and its terminal. The repeated steps were the loop, with Claude Code using each command's output to decide its next move.